**`SELF_HOSTED_RUNNER_HOST_CONFIG_DIR`**

`SELF_HOSTED_RUNNER_HOST_CONFIG_DIR`, default `~/.claude`, names the directory that the Claude Code self-hosted runner captures into its startup snapshot and seeds into each session's `CLAUDE_CONFIG_DIR`. Changes on disk apply after a runner restart. Setting the variable, even to its own default, also moves where the runner reads `.claude.json` for MCP seeding. An empty directory disables seeding entirely. The runner, the process that executes cloud sessions on your hosts, reads this from the environment only. Self-hosted environments are in public beta on Team and Enterprise plans.